**A "refusal" that is really a blocked summary**

Logs from a long Claude Messages API chat show `stop_reason` equal to `"refusal"` on a request that reached its compaction trigger with pausing enabled, and the code path for compaction never ran. Under threshold compaction (beta, `compact-2026-01-12`), a blocked summary is reported with that stop reason and not with `"compaction"`, so a branch keyed on the stop reason is skipped. Detection belongs on the content blocks. The application should search `response.content` for an entry whose `type` is `"compaction"` and branch on whether one was found.